The IT help channel at a growing company gets the same questions every week, and an administrator spends her mornings spotting repeats and pointing people to the right owner. She has been keeping a private spreadsheet of common complaints as a workaround.

Claude Tag in Slack can take on this triage through a saved channel rule, an instruction that applies to every thread in the channel. She sends Claude this:

```text
remember for this channel: when someone tags you on a request, check whether it duplicates something already reported, answer it directly if the answer exists, and otherwise route it to the right owner with a one-line summary. Track recurring themes.
```

The opening words explicitly tell Claude to save the rule, which matters because Claude usually doesn't keep preferences mentioned in passing. As worded, the rule covers requests where someone tags Claude.